The `computer_toolset_20260801` toolset has no fallback on Claude Sonnet 5.6: it is how the model supports computer use, and each earlier version of the computer use tool gets a 400 error. One of those rejected versions is `computer_20251124`. Claude Sonnet 5.5 and Claude Haiku 5.5 accept that version on Amazon Bedrock, which means Bedrock code migrating from either model is affected and has to switch to the toolset.